**IAM roles and root users in a Bedrock agent's creator information**

For an IAM role, the Anthropic Terraform provider reports two identifiers on a Managed Agents agent on Amazon Bedrock: a unique ID in `role_id` and an ARN in `arn`. For the root user it reports an ARN alone, also under the name `arn`, with no ID field beside it. All of these are read-only strings on `anthropic_beta_bedrock_agent`, with the role's values in `created_by.role_actor` and the root user's value in `created_by.root_user_actor`.